**How to download a complete Org reports CSV from Claude Academy**

Org reports is the Claude Academy view of your organization's course enrollments and completions, and it offers a CSV download.

1. Check your role. The report opens for your Claude organization's Primary owner, Owners and Admins, and for members whose custom role includes the Analytics permission. Seeing the menu item proves nothing, because everyone who is signed in sees it. Members without access get a message that Org reports aren't available for their account.
2. Sign in to Academy with the Claude account you use at work.
3. Click your avatar in the top right and choose Org reports. If claude.ai asks you to approve access to reports, approve it. An admin who can't see the organization's report may have Academy connected to a personal account or another organization, and should switch accounts.
4. Look at the Learners table's search, course and status filters. The download contains every row that matches them, not only the page on screen. To get all rows, click "Clear all" first if any filter is set.
5. Ignore the 30 days, 90 days and All time buttons, which have no effect on the file.
6. Download the CSV.

The file has one row per learner per course, with these columns:

```
claude_account_id
learner_email
course_slug
course_title
state
enrolled_at
completed_at
badge_issued_at
```

The `state` value is Enrolled, In progress, Completed, Badge earned or Withdrawn, and times are in UTC. Where `learner_email` is empty, `claude_account_id` still identifies the learner.